# Meeting Notes: Adding Google Cloud and Microsoft Foundry to a Claude Opus 5.6 Service

**Context.** The service calls Claude Opus 5.6 through the Claude API today. Two business units want it on the clouds they already use.

**Item 1: What goes in the model field on Google Cloud?** Claude Models on Google Cloud comes in a Google managed and an Anthropic managed form. For the latest models, both use the Claude API ID, so `claude-opus-5-6` stays as it is. Claude Platform on AWS would accept the same string, since it uses Claude API IDs and not Bedrock-style ones.

**Item 2: What goes in the request on Microsoft Foundry?** Foundry requests identify the model by deployment name. A deployment defaults to the Claude API model ID, or to the alias for a model that has one. *Decision:* keep the default, so that the name remains `claude-opus-5-6`.

**Item 3: Which endpoint types exist?** The Google managed offering has three: global, multi-region and regional. For comparison, Amazon Bedrock offers two for Claude Sonnet 4.5 and later: global endpoints with dynamic routing, and regional endpoints with guaranteed data routing. *Decision:* the Google Cloud unit will select a type before rollout.

**Item 4: Whose lifecycle calendar applies?** Foundry follows the Claude API schedule, so nothing new needs tracking there, and Claude Platform on AWS would likewise follow Anthropic's first-party lifecycle. The Google managed offering sets its own dates, as Bedrock does. *Decision:* if the unit picks Google managed, it owns a separate retirement check.

**Open action.** Record the platform, model string and lifecycle owner for each deployment in the service runbook.